**I was told central connector sign-in for Claude only works if you run SSO. We don't have an identity provider. Are we out of luck?**

That requirement applies to IdP-managed auth. The other identity source for Enterprise-managed auth on Team and Enterprise plans, Claude-issued auth (beta), needs neither an identity provider nor SSO on Claude's side. Anthropic still recommends enforcing SSO for your Claude organization. Be clear about what gets verified: Claude checks only that the person is a member of your organization. It doesn't check SSO, MFA, or the connector's own sign-in rules. Some connector providers also have requirements of their own, such as SSO on their side, so read the provider's setup guide.